**A teammate tried installing our Claude Code plugin using the name from its `plugin.json` and was told it's not found in our marketplace. It's definitely listed there. What happened?**

Compare the entry `name` in `marketplace.json` with the `name` in the plugin's `plugin.json`, which is called the manifest name. Installation goes by the entry name, in the form `<entry-name>@<marketplace>`. When the two names differ and someone installs by the manifest name, Claude Code reports `Plugin "<manifest-name>" not found in marketplace "<marketplace>"`.

Your teammate can install using the entry name, but the lasting fix is to make both names identical. For example, if `plugin.json` says `my-first-plugin`, the marketplace entry's `name` should also be `my-first-plugin`, and `claude plugin install my-first-plugin@my-marketplace` then matches both.